Hana, a freelance developer working for a chain of gyms, asks Claude to explain its steps before writing SQL. Her sample pairs show only a question and an answer, so nothing in the prompt demonstrates what the explanation should look like.

The Claude Cookbook guide "Text to SQL with Claude" (September 23, 2024) combines examples with chain-of-thought prompting, in which Claude breaks a problem into steps. Each example sits in its own `<example>` tag inside `<examples>` and holds a `<query>`, a numbered `<thought_process>` and an `<sql>` answer:

```
<examples>
<example>
<query>List all employees in the HR department.</query>
<thought_process>
1. We need to join the employees and departments tables.
2. We'll match employees.department_id with departments.id.
3. We'll filter for the HR department.
4. We only need to return the employee names.
</thought_process>
<sql>SELECT e.name FROM employees e JOIN departments d ON e.department_id = d.id WHERE d.name = 'HR';</sql>
</example>
</examples>
```

This layout shows Claude the reasoning format to follow for the real question.